A systems programmer adapted an old start-up script for Claude Code. It runs the requested program as a child in the background and then quits. Now his background sessions show up as failed in agent view, the Claude Code view of background sessions, with a message that names his script.

The script breaks a rule for launchers set through `CLAUDE_CODE_PROCESS_WRAPPER`: it has to finish with `exec "$@"`, replacing itself with Claude Code. Forking a child and exiting leaves an orphaned Claude Code process that the background service has no way to track, so agent view marks the session failed and the service reaps whatever the launcher left running. The corrected shape is:

```bash
#!/bin/sh
# Your organization's setup
exec "$@"
```

The variable needs Claude Code v2.1.208 or later and is ignored on Windows.